Priya builds internal tools for a university research group. A bucket the group registered with the Claude API did not pass verification, and she wants her dashboard to show colleagues exactly what went wrong.

The Claude API's External Storage beta reports this with `BetaExternalStorageFailedCheck`, an object that describes one check that an External Storage's verification failed. External Storage is a bucket registered from the organization's own cloud account. The object has three fields. `check` is the name of the check that failed, such as `versioning`. `message` is a string that explains in plain words what failed and how to fix it. `role` is the part of the access grant that the check is about, such as `ingest`.

Priya's dashboard can display `message` to colleagues as the fix, with `check` and `role` beside it.